An "edit my earlier question" button in a chat app can't modify a Claude API message thread (beta) in place, and neither can a model picker or a revised system prompt. Stored messages stay as they are, each response can be continued a single time, and the next turn always follows the most recent response. The app rebuilds the full conversation from its own copy, applies the edit or the new `system`, `tools` or `model`, and starts another thread. The request that does so is a create request.